**The + menu in Claude Desktop's message box (v20.12914.0)**

The + menu in the message box took on two jobs in Claude Desktop v20.12914.0 (2026-12-31) for third-party (3P) deployments. Where the organization allowed Auto or Skip all approvals, the picker for a task's permission mode moved into it, under Permission mode, from a row under the box. An icon beside + showed any mode but Auto. The menu also gained files and ready-made prompts from the organization's connectors, in chats and tasks on the user's computer, for connectors that offer them.